Conference organizers use a Claude-powered agent that makes several calls to assemble a schedule, and they care about when the finished schedule appears, especially on slow days. The developer has been logging only the first call and comparing averages.

In an eval hill-climb with a latency goal, each results row has a `latency_s` field that holds the task's value on the wait chosen for the latency work. For time to finish, as here, it is the whole task's seconds. A first-token metric would use the first call's value instead. Configurations are then compared at the chosen percentile, say the 95th if that was agreed. The report's latency column shows a mean, so it cannot supply that figure. The developer computes the percentile directly from the `latency_s` values in `results.jsonl` for each configuration.